Either of the two 5.2 models can give advice to Claude Mythos 5.2, and no other model can. In the beta advisor tool, one model acts as executor and a second acts as its advisor, each with its own model name. With Claude Mythos 5.2 as executor, Claude Fable 5.2 or Claude Mythos 5.2 itself fills the second role, so the advisor's `model` reads `claude-fable-5-2` or `claude-mythos-5-2`.